Team names and roles from Claude already flow into a railway operator's staff directory. Its maintainer wants an extra tab listing Claude add-ons and assumes that means storing another secret.

It may not. The directory uses a Compliance Access Key with `read:compliance_org_data`, the Compliance API's scope for organization metadata (names, types, roles and groups) and effective settings. While the Compliance API is on, that scope grants every `GET` endpoint of the Plugins API for Claude Enterprise organizations, so `GET /v1/organizations/plugins` works with no second key.

The dependency matters. With the Compliance API off, those `GET` requests return `400` unless the key also has `read:plugins` or `read:org_audit`; a key with no organization of its own gets `404` instead. The new tab should handle that failure, or run on a key that holds one of those two scopes.